The channel list in the Claude Tag API (beta, Claude Enterprise organizations only) can come back empty when it is filtered by Slack's workspace and channel IDs. The fix is to set up the channel, which gives it an ID starting with `slch_`. One check comes earlier in a Slack Enterprise Grid: look for the channel under the Grid's ID before setting it up.